**How to Put Claude Tag to Work on a Neglected Slack Channel**

Claude Tag is Anthropic's product that places Claude in Slack as @Claude. Anthropic says it can take on work in channels a team never had the bandwidth for, so that tasks that keep getting pushed out can finally be completed. A setup for such a channel can follow these steps.

1. **Add Claude to the channel.** Claude Tag is added channel by channel, so start with the one where work has been piling up.

2. **Choose what it can reach.** An admin decides which tools Claude can reach and read. A sensitive connector can be confined to a single private channel, while specific tools and resources can be given broader access. These choices can be changed at any time from the admin console.

3. **Shape its behavior there.** Skills and instructions determine how Claude works in each channel. With access to tools and data, it can take action on the team's behalf and post the results.

4. **Give it a standing instruction.** This is an instruction set once, under which @Claude works without a mention, now or in the future. Anthropic's examples include watching a channel, running a weekly digest, flagging anything urgent and paging the right person.

5. **Point it at the backlog.** The jobs Anthropic names for overlooked channels are monitoring backlogs, triaging alerts and surfacing whatever needs a human to review.

6. **Read the output in place.** Claude can share its work directly in the thread, in the format the team needs.